**Q: Someone at Rocket Money talks about "third way engineering." What does that phrase mean?**

It's Aaron Dignan's name for the philosophy behind Rowan, Rocket Money's financial agent built on Claude. Dignan, the company's VP of Product & AI, thinks most people are either "all in" on agents or stuck in a fully programmatic approach, and he considers both positions wrong. He reasons through a thought experiment: suppose superintelligence arrived tomorrow. It would almost certainly write code to automate a task like canceling subscriptions, and would not treat each cancellation as a fresh agentic problem over and over. His conclusion is, "Let's behave as if that intelligence is already here," followed by "and build accordingly."